A supplier's MCP server is slow, and the developer of a construction-procurement assistant would like it asked for its tool list as rarely as possible. The first idea is a home-made cache in front of the server.

The beta `mcp-client-2026-09-15`, offered on the Claude API and on Claude Models on Google Cloud (Anthropic managed), already provides reuse within a conversation. When the API fetches a server's tool list, the response opens with an `mcp_tool_listing` block for that server. If the assistant message is sent back as it came, that block included, later requests reuse the list and do not ask the server again.

Two habits make it work. The history keeps those blocks when messages are stored and replayed, and the `mcp-client-2026-09-15` header goes on every request that carries an `mcp_tool_listing` block.